Agent Skills on Claude Platform run inside a code execution environment that gives Claude filesystem access, bash commands and the ability to execute code. Each Skill is a directory on a virtual machine. Claude works with it through the same bash commands a person would use to move around files on a computer. A PDF Skill's directory can look like this:

```
skills/pdf/
  SKILL.md
  forms.md
  reference.md
  extract_fields.py
```